**Q: My understanding is that a second `claude purge` always mops up whatever the first one missed. Mine failed on a Claude Code build older than v2.1.339, so once I rerun it I'm finished, right?**

No, on those versions a rerun is not the whole procedure. If the `claude purge` that printed `Couldn't delete` ran on a Claude Code version before v2.1.339, go back to that list and manually delete each path in it that sits inside one of these directories:

- `~/.claude/projects/`
- `~/.claude/tasks/`
- `~/.claude/debug/`
- `~/.claude/file-history/`

That manual deletion is in addition to the usual recovery steps. You still fix the cause or follow the instructions for every listed item and run the same command again, adding the project's path if you had picked the project from the interactive list.